Dmitri's team has long kept its review prompt in `.claude/commands/code-review.md`. Running an agent through the Claude Agent SDK, he learns that Claude Code ships its own skill under that name, and he wonders which version answers `/code-review`. He also notices that the name shows up only once in the session's list of commands.

Claude Code bundles two relevant Agent Skills, `code-review` and `verify`. A custom command file in `.claude/commands/` that is named after either one shadows the bundled skill, so the team's file is what runs. The init message's `slash_commands` array lists the shared name a single time, which explains what Dmitri saw. A file at `.claude/commands/verify.md` would shadow the bundled `verify` skill in the same way. The shadowing comes from the matching name, so a command file with a different name does not cause it.